**Q: Once compaction has summarized my Claude API conversation, am I free to add tools or reword the system prompt without thinking-block errors?**

Not in Anthropic's November 9, 2026 Messages API test on Claude Opus 5.5 and Claude Fable 5.2. It used adaptive thinking, `high` effort, no caching, one tool, `tool_choice` set to `none`, `prefix_mismatch_behavior` set to `"error"`, and a 50,000-token compaction trigger. A first request of about 55,700 tokens triggered compaction, and the reply held a compaction block followed by a thinking block. Sending that reply back with one new user turn and no edits succeeded. Adding one tool to `tools`, or rewording the system prompt, got a 400 error from the prefix check on thinking blocks. One compacted conversation per model counted.